**`status` is identical for a first running result and a progress update**

`status` is the field of a `tool_result` block that, set to `"running"`, makes a tool call async on the Claude Messages API. It doesn't say which kind of running result a block is. The first running result, sent right after Claude calls the tool, and a later progress update with new output have the same value. Once you add progress updates to the sample Python async tool loop, its `add_results` function still has to tell these two apart, so it needs something other than `status` to go on.